**Troubleshooting: `user.tool_confirmation` returns 400 for a subagent's tool call (Claude Managed Agents, beta)**

*Symptom.* In a multiagent session, your client reads the primary stream (`/v1/sessions/{session_id}/events/stream`) and receives a `session.thread_status_idle` event from a subagent. Its `stop_reason.type` is `requires_action`, and `stop_reason.event_ids` names the pending events. You confirm those IDs immediately, and a request fails with a 400 error.

*Typical code.* The handler uses the Python SDK loop below, where `stop` is the event's stop reason:

```python
for event_id in stop.event_ids:
    client.beta.sessions.events.send(
        session.id,
        events=[
            {
                "type": "user.tool_confirmation",
                "tool_use_id": event_id,
                "result": "allow",
            }
        ],
    )
```

*Cause.* The primary stream can deliver the subagent's idle event ahead of the `agent.tool_use`, `agent.mcp_tool_use`, or `agent.custom_tool_use` events that it lists. Confirming a call before that call's own event has arrived can produce the 400.

*Fix.* Stop using the idle event's ID list as the trigger. Watch the primary stream for each call's own event, check its `evaluated_permission` value, and answer the call at that moment if the value is `ask`. In the Java and PHP SDKs the field is `evaluatedPermission`, and in C# and Go it is `EvaluatedPermission`.

*Also check.* The loop above has a limited scope even when the timing works out. It belongs inside the event loop of a tool confirmation handler, it allows every listed call, and it is meant only for sessions that have no custom tools and don't run in a self-hosted sandbox.